A platform engineer has inherited several agents that can retrieve web pages, and she wants to see which execution permission setting each one has for that tool. She manages them with the Anthropic Terraform provider (`anthropics/anthropic`), a public beta that handles Claude Managed Agents resources as code.

The provider's `anthropic_beta_agents` data source returns agents in its `items` list. The permission policy for executing the `web_fetch` tool sits at this schema path:

```
items.tools.agent_toolset_20260401.configs.web_fetch.permission_policy
```

That object has three attributes: `always_allow`, `always_ask` and `auto`. All three are read-only, so she can inspect the policy through the data source but cannot set it there. The schema lists no nested fields under any of the three, which means she has no deeper values to look up inside `always_allow`, `always_ask` or `auto`.